**Exercise: name the role behind each action**

Seven IAM roles give Anthropic access to an Amazon S3 bucket used as customer-owned storage for Enterprise Frontier Safeguards (EFS, in beta). Each role permits one kind of work. For every action below, identify the role by its name ending.

1. A delete marker is added to an object under `slab-manifest/`.
2. A version of an object under `media/` is permanently removed.
3. A test object is written under `verify/`, read back and deleted.
4. Unfinished multipart uploads are listed across the whole bucket.
5. `inventory/` is listed and the bucket's configuration is read.
6. A response from your team under `review-responses/` is edited.

**Answers**

1. `maintenance`. It reads, writes and adds delete markers under `slab/`, `media/` and `slab-manifest/`, holds `kms:GenerateDataKey` and `kms:Decrypt` on the bucket's KMS key, and never removes an object version.
2. `media-erasure`. Listing `media/` and permanently deleting versions there is all it does, and it's the only role without KMS permissions. Three other roles delete permanently in their own areas: `verify` (test objects and versions), `transcripts` (Transcript versions under `transcripts/`) and `review` (Safety Cases, summaries and Safety Notices).
3. `verify`. It also lists object versions under `verify/` and adds `kms:DescribeKey` to `kms:GenerateDataKey` and `kms:Decrypt`.
4. `maintenance` again.
5. Either `maintenance` or `verify`. The first reads the inventory reports, and the second can read the inventory report manifests.
6. Not `review`, although it works with that prefix. It reads and lists responses but can't write, change or delete one. Its writes go to `review-cases/` (Safety Cases, which it also reads and lists), `review-summaries/` (summaries) and `review-notices/` (Safety Notices).